Someone building a bootstrap endpoint for the Claude for Office add-in, meaning the service that supplies each user's config at startup, may prefer to start from working code. The `/claude-for-msft-365-install:bootstrap` command from anthropics/financial-services has Claude direct that person to a Python/FastAPI reference handler that can be run and copied. It comes with RBAC, or role-based access control, for `skills` and `mcp_servers`. The example lives at `examples/python-bootstrap/`.